**Is a formal review needed at all?**

An engineering lead asks Hannah, the company's privacy counsel, whether a planned change needs a formal privacy write-up or can skip one. Hannah wants her answer to rest on more than habit.

The `pia-generation` skill, in the privacy-legal plugin of Anthropic's anthropics/claude-for-legal repository, treats this as a check that comes before drafting a Privacy Impact Assessment (PIA). It tells Claude to look in two places. The first is the house trigger, the team's own criteria for when a PIA is done, kept in the plugin's configuration. The second is research into the mandatory-assessment triggers for each applicable regime, citing primary sources and verifying that they are current.

Both are consulted because a house trigger may not match the regulatory ones: some teams assess everything, others only high-risk work. Currency matters because thresholds and definitions shift over time.